**Decision guide: a Claude Code slash command fails its tests**

The testing guide in the plugin-dev plugin's command-development skill (`testing-strategies.md`, GitHub repository anthropics/claude-plugins-official) matches four symptoms to four sets of checks. Each example assumes that the command is defined in the Markdown file `.claude/commands/my-command.md`.

**Is the command missing from `/help`?** Confirm the file's location, set its permissions, read its opening lines for syntax errors, and then restart Claude Code in debug mode.

```bash
ls -la .claude/commands/my-command.md
chmod 644 .claude/commands/my-command.md
head -n 20 .claude/commands/my-command.md
claude --debug
```

**Do arguments fail to substitute?** Dynamic arguments use placeholders such as `$1` and `$ARGUMENTS`. Search the file to verify their syntax, and try a minimal command first.

```bash
grep '\$1' .claude/commands/my-command.md
grep '\$ARGUMENTS' .claude/commands/my-command.md
echo "Test: \$1 and \$2" > .claude/commands/test-args.md
```

**Do bash commands fail to execute?** Look at the `allowed-tools` field in the YAML frontmatter, verify the !` syntax that marks bash execution, and run the underlying command by hand. Here `date` and `echo "test"` are the manual tests.

```bash
grep "allowed-tools" .claude/commands/my-command.md
grep '!\`' .claude/commands/my-command.md
date
echo "test"
```

**Do file references fail?** A command refers to a file with the `@` syntax. Check that syntax, confirm that the referenced file exists, and check the permissions on that file.

```bash
grep '@' .claude/commands/my-command.md
ls -la /path/to/referenced/file
chmod 644 /path/to/referenced/file
```

The pair `ls -la` and `chmod 644` appears twice, with different targets. For a missing `/help` entry it is aimed at the command file, and for a broken reference it is aimed at the file being referenced.